**Worked example: from S3 data to a metrics view with the Rill plugin**

Suppose an analyst is extending a project in Rill, which the Rill plugin's Claude marketplace listing calls a code-first BI (business intelligence) tool. Everything the analyst adds takes the form of YAML and SQL resources, arranged in a declarative DAG (directed acyclic graph). Three prompts suggested in the listing show how different parts of the plugin come into play.

First comes ingestion. The analyst types, "Add an incremental model that ingests data from S3". Data models are the subject of the `rill-model` skill, which covers both incremental loading and partitioned loading. For guidance on project structure and development patterns, the relevant skill is `rill-development`.

Next the analyst wants to understand an existing model and asks, "Profile the columns in my events model and suggest dimensions". Data profiling is offered through the plugin's MCP (Model Context Protocol) connection to a local Rill Developer server, the same connection that supplies SQL queries and live project status. For this integration to work, a Rill Developer server must be running on `localhost:9009`.

The last request turns to the semantic layer: "Create a metrics view for my orders table with revenue and customer count measures". Here the matching skill is `rill-metrics-view`. It deals with metrics views and their dimensions, measures and security policies, and in this prompt revenue and customer count are the two measures requested.